**Q: I figured routings always come in live from the ERP connector in Claude for Manufacturing's data-consolidate skill, whichever ERP you have. True?**

That is mistaken. Routings, meaning the operations, work centers, and setup and run standards per part and revision, come by connector only from NetSuite, and only where manufacturing routings are licensed. Otherwise the data-consolidate skill takes them from an export of the ERP (enterprise resource planning system) or from an Excel sheet dropped in, in CSV or XLSX form.

Infor M3 always takes the export for routings. A plant on M3 therefore supplies routings as a file even though its items, orders and inventory positions arrive through the connector.